**Developer account as a Zoom test account**

The developer account is the first of the test-account options in the Zoom plugin's testing guide, part of Anthropic's knowledge-work-plugins repository. It means using one's own Zoom account for initial development and creating test meetings manually. The guide attaches a condition about account tier. A free account works for basic API testing, while testing the SDK needs a Pro account.